**Check the scopes before sending a linked customer back to approve**

Before you send someone through the approval flow for a profile that's already connected to their Claude organization, compare the scopes you're about to request with those on the existing connection. The code exchange acts on that comparison, so `billing:attribution` requested twice, `billing:attribution offline_access` requested twice, and a changed set of scopes each end differently. In Linked billing, the Claude Platform beta for billing Claude API usage to customers, this situation is called a customer approving again.